Before Claude suggests moving any job on a plant's schedule while running the daily-production-report skill, it is told to load one document that sets the limits of such a proposal. That document is `reschedule-scope.md`, titled "The reschedule proposal — and where it stops." It ships with the Claude for Manufacturing plugin in Anthropic's anthropics/claude-plugins-official repository. Anyone adopting it should know the plugin's stated status: a reference implementation, not actively maintained, supplied AS IS and with no warranty.